A "file not found" error keeps hitting Samir's extraction script, though the file is visibly in the unpacked bundle under a slightly different name. He integrates systems for a chain of garden centers and looks files up by their original paths.

In a ZIP archive from the Compliance API's Artifact version download (`multi_file_format=zip` on `GET /v1/compliance/apps/code/artifacts/{artifact_id}/versions/{version_id}`), a name that could not be saved or opened safely on every operating system is changed. The index, `files.json`, records the mapping. Each entry in its `files` list has:

- `original_path`, the file's path in the version.
- `exported_as`, its path in the archive: the top-level folder, then `files/`, then `original_path`.
- `sha256`, in lowercase hex.
- `size_bytes`, before compression.
- `mime_type`.

Samir should use `exported_as`, not `original_path`, to find a file in the archive.